**What's the point of re-querying old time ranges on the Compliance API Activity Feed? My windows already cover every second once.**

Covering every second is not the same as catching every activity. Suppose an activity belongs to the 07:00 to 08:00 window but is indexed only after you queried that window. The next window begins at `created_at.gte=2026-04-20T08:00:00Z`, so the activity is behind the lower bound and never appears in any later window.

Two fixes are available. Widen each new window so that it overlaps the previous one by a few minutes, or run a periodic reconciliation pass that re-queries an older window. Both approaches return some activities more than once, so deduplicate on the activity `id`.